**Still on Claude 4 models. Which exact IDs can stream?**

*Legacy app. Haiku 4.5 for quick replies, Sonnet 4.6 for the rest, maybe an Opus later.*

Both of your current models support Messages API streaming, which delivers the response incrementally when you set `"stream": true`. Six 4-series Claude models are supported. For Haiku the ID is `claude-haiku-4-5-20251001`, and for Sonnet it is `claude-sonnet-4-6`. If you add Opus, you have four choices: `claude-opus-4-8`, `claude-opus-4-7`, `claude-opus-4-6` and `claude-opus-4-5-20251101`. Copy the strings exactly. The two 4.5 IDs end in a date, `20251001` for Haiku and `20251101` for Opus, while the other four have no date suffix.